A museum's digital team is building an agent that traces the ownership history of paintings across many sources. The developer has set aside an afternoon to write rules on when the inexpensive model should seek a smarter model's opinion.

That afternoon is probably unnecessary. The advisor tool, a beta feature of the Claude API (header `advisor-tool-2026-03-01`), connects the executor model running the task to a higher-intelligence advisor model, and it includes a built-in description. That description nudges the executor to call near the start of a complex task and again when it runs into difficulty. Research tasks typically need no further prompting, so the Python tool definition is enough to begin:

```python
tools = [
    {"type": "advisor_20260301", "name": "advisor", "model": "claude-opus-5-6"}
]
```

Coding is a different case. There, an executor without system-prompt steering tends to call the advisor too rarely, and Anthropic suggests added prompt text.